Omar has two async Rust functions that fetch alerts and forecasts. He started sketching a `match` on the tool name to send each incoming call to the right function, and wonders where these functions should live in a Model Context Protocol (MCP) server.

The weather tutorial for the `rmcp` crate puts them on a server struct that holds a `ToolRouter`. The struct derives `Clone`, the impl block carries the `#[tool_router(router = tool_router)]` attribute, and the constructor fills the field by calling `Self::tool_router()`:

```rust
#[derive(Clone)]
pub struct Weather {
    tool_router: ToolRouter<Weather>,
}

#[tool_router(router = tool_router)]
impl Weather {
    fn new() -> Self {
        Self {
            tool_router: Self::tool_router(),
        }
    }
}
```

Omar then adds his functions to the same impl block as methods marked with `#[tool(...)]`. The tutorial imports the type from `rmcp::handler::server::router::tool::ToolRouter` and enables the crate's `server`, `macros` and `transport-io` features.